**Q: Can I approve Claude's edits in Word one at a time, or does it just overwrite my text?**

You can approve them individually. Claude for Word, the Microsoft Word add-in for Pro, Max, Team, and Enterprise plans, has a tracked changes mode. While that mode is on, every edit Claude makes arrives as a revision, with the original wording shown as a deletion and the new wording as an insertion. You accept or reject each revision in Word's native review pane.

Review every edit before you accept it. To revert one, use Word's standard undo: Ctrl+Z on Windows or Cmd+Z on Mac.